Priya runs a nightly job that has Claude Code summarize the day's commits. Twice last month it failed because the chosen model was overloaded, so she wrapped it in a shell loop that retries with a different model name.

The Claude Code CLI flag `--fallback-model` does that job for her. When the primary model is overloaded or unavailable, as with a retired model, Claude Code switches automatically to the models she names. The value is a comma-separated list, and Claude Code tries the entries in order:

```bash
claude --fallback-model sonnet,haiku
```

Here `sonnet` is tried first and `haiku` second. If Priya wants the same chain in every session without retyping it, she puts it in the `fallbackModel` setting. When both are present, the flag overrides the setting.